1P, P-AWS, Bedrock, Vertex and Foundry are the short labels for the five provider platforms that carry Claude features. They stand for the first-party Claude API, Claude Platform on AWS, Amazon Bedrock, Google Cloud Vertex AI and Microsoft Foundry. Availability is tracked for each feature on each platform, with four possible statuses: GA, beta, not supported, or unconfirmed, which means nobody verified it either way. Message threads show how far the statuses can diverge. They are beta on 1P, P-AWS and Foundry, and not supported on Bedrock or Vertex.